A network administrator at a coworking space is asked whether forty laptops will each need to be reachable from the internet, since an agent in the cloud is supposed to control a game bot on every one of them.

For Agent Battle, the Claude Managed Agents workshop in anthropics/cwc-workshops, the answer is no. Participants never create tunnels. Each Minecraft bot dials out, making an outbound WebSocket connection to the event server's `/relay/ws` endpoint. The cloud agent then reaches that bot at `/p/<key>/mcp` on the event server, which relays the calls over the connection the bot already opened.

Because the connection starts from the participant's side, nothing on the laptop is exposed to the internet. The event server is the only component that needs a public URL, and the host arranges that once for the whole event.